A developer at a staffing agency is wiring up an agent that fills in a desktop scheduling form. His handler needs to support clicking three times in a row and entering text from the keyboard, and he wants to know what inputs to expect.

Two actions of the computer toolset in the Claude Messages API cover this. The `triple_click` action, with input `ComputerTripleClickInput`, triple-clicks the left mouse button at the specified (x, y) pixel coordinate. If `coordinate` is omitted, it clicks at the current cursor position, so the handler must allow for that case. The `type` action, with input `ComputerTypeInput`, types a string of text on the keyboard, taken from its `text` field:

```json
{ "text": "Night shift, Building B" }
```

Both appear in `tool_use` blocks with `toolset_name: "computer"`.